**My understanding is that Claude Tag doesn't piggyback on an employee's login when it touches our systems. Have I got that right?**

That's correct. With Claude Tag, Anthropic's product for tagging @Claude in Slack, Claude has its own account in an organization's systems rather than a borrowed login. Every credential's use is logged. Anthropic says this means the question "what did Claude do, and who asked for it?" always has an answer. The company presents this under the heading of customizable identities for granular governance, with Claude acting under its own identity and admins configuring its access.